Samir is writing the page where Zoom sends users after they approve his language-school app, and he wants to show something sensible when it goes wrong. The partner-built Zoom plugin's token-lifecycle guide includes an example `/callback` handler. It posts the authorization code to `https://zoom.us/oauth/token` with `grant_type: 'authorization_code'`, `code` and `redirect_uri`, then saves the tokens. An `invalid_grant` error means the code expired (error 4733) or was already used, so the handler asks the user to authorize again:

```javascript
app.get('/callback', async (req, res) => {
  const { code } = req.query;
  try {
    const response = await axios.post('https://zoom.us/oauth/token', {
      grant_type: 'authorization_code',
      code: code,
      redirect_uri: process.env.REDIRECT_URI
    }, ...);
    await saveTokens(response.data);
  } catch (error) {
    if (error.response?.data?.error === 'invalid_grant') {
      res.send('Authorization code expired. Please re-authorize.');
    }
  }
});
```